**A brewery supplier's order parser meets an exception**

The list of supported models looked reassuring to a developer at a malt and hops supplier: Claude Fable 5, 5.1 and 5.2 and Claude Mythos 5, 5.1 and 5.2 all support structured outputs, the Claude API capability that holds output to a JSON schema. She planned to have Claude Mythos 5.1 convert emailed orders into records. Her account, however, is a CMEK organization.

In a CMEK organization, structured outputs are not available for Claude Fable or Claude Mythos models. That covers both halves of the capability: JSON outputs (`output_config.format`) and strict tool use (`strict: true`). The order parser therefore sends its requests without `output_config.format` and defines its tools without `strict`. The validation moves into the application, which checks each order record and each tool input in code before using it.